**Q: Does the first turn of a Claude Code cloud session have to wait on my stdio MCP server? Its config has `alwaysLoad` set to false.**

Not from version 2.1.288 on. Claude Code 2.1.288, released October 2, 2026, improved cloud sessions so that a new conversation's first turn no longer waits for a stdio MCP server whose config sets this:

```
alwaysLoad: false
```

The improvement was described with three conditions: the session is a cloud session, the MCP server is a stdio server, and its config sets `alwaysLoad: false`. Your setup matches all three, so the first turn of a new conversation goes ahead without waiting for that server.